In a hiking-trail directory, distance and elevation gain are pulled from park brochures, each with a link to its passage. The developer joins all the reply text into one string and splits it on newlines, then finds no way to tell which passage belongs to which line.

Responses with citations from the Claude API keep `citations` on individual `text` blocks, so lines must be rebuilt block by block. Read the blocks in order, add each one's text to the current line, begin a new line at each newline character, and attach a block's citations to every line containing part of its text. In Python, with `content` as the response's JSON array:

```python
lines = [{"text": "", "citations": []}]
for block in content:
    if block["type"] != "text":
        continue
    for i, part in enumerate(block["text"].split("\n")):
        if i > 0:
            lines.append({"text": "", "citations": []})
        if part:
            lines[-1]["text"] += part
            lines[-1]["citations"] += block.get("citations") or []
```